**Q: Does working under HIPAA mean giving up Claude's reason-before-answering feature altogether?**

No. That feature is called thinking, and it is HIPAA eligible for `/v1/messages` requests that use `thinking`. Claude can still work through a problem before it writes the answer.

One piece has to be left out: thinking titles, the short status lines that an app can display while Claude thinks. Titles aren't HIPAA eligible. They come with the `thinking-display-titles-2026-12-01` beta header, and a request from a HIPAA-enabled organization that carries this header returns a 400 error. A developer under HIPAA therefore keeps thinking in Messages API calls and omits titles along with their header.